Enabling Claude Code contribution metrics (public beta, Claude for Teams and Claude for Enterprise) takes four steps and two roles. First, a GitHub admin installs the Claude GitHub app on the organization's GitHub account from github.com/apps/claude. Second, an Owner opens claude.ai/admin-settings/claude-code and enables the Claude Code analytics feature. Third, the Owner enables the "GitHub analytics" toggle on that page. Fourth, the Owner completes the GitHub authentication flow and selects which GitHub organizations to include. The metrics cover github.com repositories and are unavailable with Zero Data Retention or customer-managed encryption keys.